**I shortened the token to fit my database column. Is that why my retry fails?**

*My app saves the credit token from a Claude refusal in a fixed-length column and reads it back for the retry. The Claude API answers with a 400.*

Very likely. Fallback credit (beta, header `fallback-credit-2026-07-01`) gives a refused request a token that you send when you retry on another model, so that you don't pay to cache the conversation twice. A token that was altered or truncated produces this 400 `invalid_request_error`:

```text
fallback_credit_token: invalid or malformed
```

Keep the value intact and send exactly what you received. If the truncated copy is all that remains, make the retry with no token.